**Does every developer on my team have to run the same add command to get our MCP server in Claude Code?**

They don't. Add the Model Context Protocol (MCP) server once at project scope, which writes its definition to `.mcp.json` in the project root:

```bash
claude mcp add --scope project --transport http claude-code-docs https://code.claude.com/docs/mcp
```

Then commit `.mcp.json` to version control. When teammates clone the repository and start Claude Code, they see a prompt to approve the server, and after approval it connects for them too.

If you previously added the same server at the default `local` scope, remove that entry first with `claude mcp remove claude-code-docs --scope local`, so the server is defined only once.